**Worked example: finishing iteration 2 of a skill test**

Suppose Claude is following the skill-creator skill from Anthropic's claude-plugins-official GitHub repository to improve a skill named `my-skill`. All second-round runs have finished, so Step 4 of the eval workflow starts. Its five parts run in order: grade, aggregate into a benchmark, do an analyst pass, launch the viewer, and tell the user where to look.

During grading, one assertion (a pass/fail check on the outputs) can be verified programmatically. Claude writes and runs a script for it, following the skill's advice that scripts are faster and more reliable than eyeballing and can be reused across iterations.

After aggregation and the analyst pass, Claude launches the viewer in the background. Because this is iteration 2, it adds `--previous-workspace` pointing at iteration 1:

```bash
nohup python <skill-creator-path>/eval-viewer/generate_review.py \
  <workspace>/iteration-2 \
  --skill-name "my-skill" \
  --benchmark <workspace>/iteration-2/benchmark.json \
  --previous-workspace <workspace>/iteration-1 \
  > /dev/null 2>&1 &
VIEWER_PID=$!
```

The last line stores the process ID. No custom HTML is written, as the skill directs Claude to use `generate_review.py`.

On the "Outputs" tab the user sees a single test case at a time, with its prompt, the output files rendered inline where possible, and a feedback textbox that auto-saves. Grading was run, so a collapsed Formal Grades section lists assertion pass/fail. The second iteration also brings a collapsed Previous Output section and, below the textbox, the comments the user left last time.